To stop Claude from writing to a connected service while leaving reads open, an Owner on a Team or Enterprise plan can set the write/delete tools to Blocked and the read-only tools to Always allow. The third value is Always ask, formerly called Needs approval, and any of the three can apply to a whole category or to a single permission. These choices are made by selecting the connector and opening its Tools tab. When no tools are listed there, the service must first be connected to the Owner's own account.